`one of these is missing, too long, or can't be used` is a Claude Code message for in-app sign-in to an organization's cloud provider. After the colon it names the settings to check, and the admin corrects the matching fields on the **Connection** page of the Enterprise Admin Console. Until then, Claude Code refuses each prompt. Claude Code accepts a client ID of up to 512 characters and scopes of up to 512 characters each. Versions before 2.1.345 accept a client ID of up to 128 characters and scopes of up to 512 characters in total.